In the scientific-problem-selection skill of Anthropic's bio-research plugin, the Skill 9 Meta-Framework sets a sequence for the first month. It advises working through Skills 1-4, which it calls the foundation and which cover ideation, risk, impact and parameter strategy. The researcher then shares the result with a mentor for an alignment check and iterates if major changes are needed. After that come Skills 5-8, which the framework labels execution planning.